Multiagent orchestration in Claude Managed Agents (beta) splits control between the developer and the agent. The developer decides which approaches are available: subagents (delegated tasks), dynamic workflows (programs that run many agents in the background), and an advisor (a model consulted for guidance). The developer can also limit the agent to agents on a list. The agent then determines when to use what it has been given. The system prompt can guide that choice by saying when to use a workflow run.